A change of certificate option, for an MCP tunnel install in Claude Enterprise that is already running, takes the form of a replacement: a second install takes over from the first. The options involved are setup token, your own CA (certificate authority), and your own server certificate. A move from "your own CA" to "your own server certificate," for example, is made through such a second install.